**Q: Artboard size and naming convention for printed pages in the K-12 lesson plan skill?**

Each printed page is its own fixed US-Letter artboard of 816 × 1056, one artboard per sheet of paper. This is set by `rendering/claude-artifact.md` in the `k12-lesson-plan-creation` skill of anthropics/k12-teacher-skills. The artboards run left to right in reading order on the lesson's Design canvas. Each is named for its document and page number:

```
student_materials-p1
student_materials-p2
```

The title of the artboard is the document's plain name, such as "Student materials". Student pages and the observation template are always fixed pages; Claude never makes them tall or flowing ones.